A product counsel under launch pressure is tempted to give one-word answers during setup and asks why the detail is worth the trouble. The cold-start-interview skill of the privacy-legal plugin (anthropics/claude-for-legal) gives the reason: every command in the plugin reads from the configuration this interview writes.

A generic configuration, the skill explains, produces generic output. That means a default position on data processing agreements (DPAs), a default format for privacy impact assessments (PIAs), a default workflow for data subject access requests (DSARs), and a review that treats a B2B processor agreement the same as a consumer-controller one.

The skill's remedy is for the user to give the actual regulatory footprint, actual DPA positions and actual PIA house style. It says that the more specific the answers are, the more the outputs will feel like the user's own.